**Reference entries: three Claude Marketplace customers and their tools**

Anthropic's article of September 23, 2026 covered three companies that bought partner software through Claude Marketplace, which lets a company put part of its Anthropic commitment toward tools it already relies on.

**CodeRabbit.** This company builds on Claude to validate AI-generated code so that engineering teams can control what ships. Since its agents write and test code, it runs them on Vercel, and it expanded its Vercel plan through Claude Marketplace.

**Power Digital.** This marketing agency expanded its Snowflake capacity using its existing Anthropic commitment. Anthropic reported that Claude ran across the company, covering client deliverables, finance operations and the models built into its own products, with usage up from about 12 engineers in January to more than 800 people.

**Spotter.** ThoughtSpot's AI analyst appears in Claude's connectors directory. Users of the connector can stay in Claude while they analyze data, build and explore dashboards, and take actions.

**ThoughtSpot.** The maker of an agentic analytics platform, it also expanded Snowflake capacity from its existing Anthropic commitment. Francois Lopitaux, its SVP Product Management, said the company would like to sell its own agentic products through Claude Marketplace.

**Vercel Sandbox.** Each CodeRabbit agent's code runs here in an isolated Linux microVM that has its own filesystem and network, separate from other jobs and from CodeRabbit's own systems.

**Vercel Workflows.** This product coordinates the agents' work, allowing long-running jobs to pause, resume and finish without reaching a time limit.